The head of a legal department finds that three of her lawyers give three different answers on the same type of clause, and she wants everyone working from the same standards. GC AI, a Claude-powered platform, is designed for that kind of consistency. A lawyer typically brings in a legal question, issue, contract, or document, and the system routes it through governed workflows built for common in-house tasks: contract review, regulatory research, and internal legal guidance. Although GC AI is built on an agentic infrastructure, it focuses on reliable, operational outputs rather than open-ended model interaction. It can embed the department's institutional knowledge, including approved positions, risk tolerance, preferred language, and internal guidance, into those workflows, whether a lawyer is reviewing, drafting, or researching.